The Start tier of the Claude API has these standard maximums, in requests (RPM), input tokens (ITPM), and output tokens (OTPM) per minute:

- Claude Opus 5.6/5.5, Sonnet 5.6/5.5, Haiku 5.5: 4,000 RPM, 2,000,000 ITPM, 400,000 OTPM
- Claude Opus 5, Opus 4.x, Sonnet 5, Sonnet 4.6, Haiku 4.5: 1,000 RPM, 2,000,000 ITPM, 400,000 OTPM
- Claude Fable 5.2, and the Fable 5.1/Fable 5 group: 4,000 RPM, 500,000 ITPM, 100,000 OTPM

Each named model or group has its own set of these limits.